Live demonstrations of Claude analyzing emails, calendar events and documents alongside web searches make up part of an Anthropic webinar, and the company's Applied AI team gives them. Before the demonstrations comes the vision behind the features, shared by Scott White, whose listed title is Head of Product, Enterprise at Anthropic. The on-demand session is "Claude for Work: Unlocking the power of Claude with research and the Google Workspace integration."